A clinical development team that has not settled on a study design can get the research from Claude first and leave the drafting for later. Claude can sum up what it found and propose a design, and moving on to a complete protocol stays possible once that is done. To work this way, the team asks Claude to use the Clinical Trial Protocol skill in Research Only mode.